**The Financial Analysis Model in Claude Academy's case practice example**

In Claude Academy's case interview example, Claude builds an Excel model called the Financial Analysis Model. It has five parts:

- A data extraction sheet with revenue, costs, market data and customer segments, organized and labeled
- Calculation sheets for profitability by business line, margins and growth projections
- Framework templates for break-even analysis, market sizing and competitive positioning
- Scenario analysis with adjustable assumption cells for testing different strategies
- A dashboard summary of key findings and metrics that should drive the recommendation